`--print` mode in Claude Code started honoring an agent's `tools:` and `disallowedTools:` frontmatter in version 2.1.119 (April 23, 2026), which brought it in line with interactive mode. A second agent change in that release concerned `--agent <name>`: for built-in agents, the flag began honoring the `permissionMode` set in the agent definition.

```bash
claude --print
claude --agent <name>
```